**How do I tell whether the Claude API dropped thinking blocks from my request?**

Read the `input_transformations` field of the response. It lists the thinking blocks that the Claude API dropped or let through.

The field belongs to preserved thinking, the feature that determines whether models such as Claude Fable 5.1 and Claude Opus 5.6 can use thinking blocks you send back from earlier turns. It's useful because a drop can happen without an error. A block that a newly selected model can't use is dropped and the request doesn't fail on it. The API can also drop blocks that fail the prefix check (the test that `system`, `tools` and earlier messages are unchanged), depending on `prefix_mismatch_behavior`.